An advisor can read an estate brief's comparison table and flags in the file, so the chat reply leaves them there and opens with the same Executive Summary that begins the brief. Each flagged mismatch also carries a recommendation to bring in the household's estate attorney before the advisor counsels the client on what to do next. These conventions are among the instructions for Claude in the estate-and-tax-brief skill of Claude for Financial Advisors, Anthropic's plugin.